**We need a Claude Managed Agent to cross-check about 400 product listings against supplier spec sheets. Is there a built-in feature for jobs shaped like that?**

Use dynamic workflows. In Claude Managed Agents (beta), they suit work with many pieces: hundreds of documents to review, many sources to cross-check, or one step repeated over many items. They are also the recommended setting for any agent that uses other agents. The agent writes a program that runs many agents in phases, and a `system` prompt line tells it when to start a run. Every agent in a run uses tokens, so budget the session. The amount is in cents, so `"2500"` is $25. Amazon Bedrock doesn't accept this `multiagent` type. In Python:

```python
checker = client.beta.agents.create(
    name="Listing checker",
    model="claude-opus-5-6",
    system="You check listings against spec sheets. For many listings, start a workflow run.",
    multiagent={"type": "multiagent_20261001", "workflows": {"type": "enabled"}},
)

session = client.beta.sessions.create(
    agent=checker.id, environment_id=env.id,
    budget={"type": "limit", "max_list_cost": {"amount": "2500", "currency": "USD"}},
)
```